Kenji handles software for a small architecture studio. A partner has asked to add a legal-help plugin to Claude, and Kenji wants to see exactly which actions it gives Claude before he agrees.

The plugin is Rocket Lawyer, which connects Claude users with Rocket Lawyer's network of attorneys. Its page in the Claude marketplace lists ten tools, the named functions that the plugin provides:

- `ask_an_attorney`
- `check_entitlement`
- `create_consult`
- `get_all_questions`
- `get_attorney_availability`
- `get_practice_areas`
- `get_question_status`
- `get_rocketlawyer_legal_options`
- `prepare_document_upload`
- `submit_consult`

Kenji can set these names beside what the listing says the plugin offers: describing a legal question to be matched with an attorney, uploading a contract for Claude to flag what looks risky, and booking time with an attorney without leaving the chat. He should also note that the Rocket Lawyer plugin requires a Rocket Lawyer account, which is free to start.